**`evaluated_permission` on a custom tool call: act immediately**

`evaluated_permission` is the server's permission decision on an `agent.custom_tool_use` event, which Claude Managed Agents (beta) emits when the agent calls a custom tool. When the field is present, the client acts as soon as the event arrives:

- `allow`: run the tool and send `user.custom_tool_result`.
- `ask`: send `user.tool_confirmation`.
- `deny`: do not run the tool.

The client should not wait for `session.status_idle`. A session stays `running` while it has other work to do, so an idle event for this call can come much later, or never.